`client.models.embed_content` is the Google GenAI SDK call that generates an embedding, a numerical representation of a text's meaning, on Google Cloud's Vertex AI. It receives the model name, here `text-embedding-005`, and the text as `contents`. The Claude Academy course on Claude with Vertex AI wraps it in a Python function, `generate_embedding(text)`, which returns `[]` when the response has no embeddings and otherwise returns `[e.values for e in response.embeddings]`, the floating-point numbers representing the text's semantic meaning.

```python
from google import genai

client = genai.Client(
    project="YOUR_PROJECT_ID",
    location="global",
    vertexai=True
)

def generate_embedding(text):
    response = client.models.embed_content(
        model="text-embedding-005",
        contents=text
    )

    if not response.embeddings:
        return []

    return [e.values for e in response.embeddings]
```